**Supported document types in Claude**

The document types that Claude accepts for upload are PDF, DOCX, CSV, TXT, HTML, ODT, RTF, EPUB, JSON and XLSX. One of these ten formats carries a condition: an XLSX file can be uploaded only when code execution and file creation is enabled in the user's account. A person who plans to attach an XLSX file should turn on that setting first.